**Shipping instructions inside a Claude Code plugin**

To give Claude instructions through a plugin, write them as a skill, a `SKILL.md` file that Claude can load when its description matches the task. Putting the text in a file at the plugin root as if it were project context does not work. Claude Code's validator flags that mistake when run in a shell from the plugin directory:

```bash
claude plugin validate .
```

It warns `CLAUDE.md at the plugin root is not loaded as project context`. The file that Claude Code skips in that position is `CLAUDE.md`.